Tunnels API key exposure in Claude Enterprise is handled across all of an organization's research preview MCP tunnels. An Owner first revokes each active key with **Manage keys** under **Tunnels API** on the **Tunnels** page. Each tunnel's **Beta token** is then treated as exposed. A Beta token has no **Revoke**, so the Owner rotates it, and the tunnel clients that use it are disconnected. The Owner also contacts the Anthropic account team. Tunnels marked "This is a beta tunnel" follow their own steps, which archive them permanently.